A contributor gives one of the cloud-specific clients of the Anthropic SDK for TypeScript a new setting, then finds that a copy of the client made with different options has lost it. The CLAUDE.md of the anthropic-sdk-typescript repository describes the pattern she missed. A platform client, meaning one of the clients in `packages/{aws,bedrock,foundry,google-cloud,vertex}-sdk`, keeps its own state in private fields. It carries that state into copies through its override of `withOptions`. Her fix is to hold the setting in a private field and pass it along in the client's `withOptions` override.

A related rule covers parts of the API that a platform lacks. A resource that the platform doesn't serve is a getter that throws, so code that reaches for such a resource on that client gets an error.